A property-management company builds an agent on the Claude API to handle tenant requests. Its house rule says a manager must approve any repair order before a contractor is booked. The developer wonders where that rule should be enforced, and half expects Claude to know which steps need sign-off.

Claude does not know an application's security boundary, its approval policy or its UX surface (the interface that users see). The work is divided: Claude emits tool calls, and the harness, meaning the developer's own code that runs the agent, handles them. The approval rule therefore belongs in the harness.

What the harness can do depends on the shape of the calls it receives. A booking sent as a shell command arrives as an opaque string. A booking defined as its own tool arrives with typed arguments, so the harness can recognize it and hold it for the manager's approval.